A product counsel learns that the growth team wants to tailor welcome emails to how new users behave. He wants to know what to type to check that one idea, and what to type for a general review.

In the privacy-legal plugin from Anthropic's anthropics/claude-for-legal repository, one command covers both, and the argument selects the mode of the policy-monitor skill:

```
/privacy-legal:policy-monitor
/privacy-legal:policy-monitor "We want to start using behavioral data to personalize onboarding emails"
```

The first line has no argument, so it runs sweep mode, also called crawl mode, which scans saved outputs for practices the privacy policy doesn't reflect. Passing `--sweep` does the same thing. The second line supplies a description of a proposed new practice, which triggers direct query mode. For the email idea, he uses the second form.